**Q: I figured the `Write` tool in the TypeScript Agent SDK only creates new files and leaves existing ones alone. Is that right?**

No. `Write` writes a file to the local filesystem, and if a file already exists at that path, it gets overwritten. The input type, `FileWriteInput`, consists of two required strings, `file_path` and `content`. It has no optional fields, so there is no flag for appending or skipping an existing file.

```typescript
type FileWriteInput = {
  file_path: string;
  content: string;
};
```

For changing part of an existing file, the separate `Edit` tool performs exact string replacements.